**Is there a managed setting in Claude Desktop for choosing which kinds of content get captured over OTLP?**

Yes. Claude Desktop v1.15962.0 (2026-06-25) added `otlpContentCapture`, a managed configuration key for content capture categories. Its type is `enum[]`, so you supply a list drawn from five values: `userPrompts`, `assistantResponses`, `toolDetails`, `toolContent` and `rawApiBodies`.

Use the name `otlpContentCapture` when you deploy through MDM (plist or registry). In JSON, for a local file or bootstrap remote configuration, it is the array `contentCapture` inside the `otlp` object. This example selects two of the five categories:

```json
{
  "otlp": {
    "contentCapture": ["toolDetails", "toolContent"]
  }
}
```